**Keeping data loaded longer for small analyses**

When a smaller Claude Science job suffers from cloud memory being cleared, running it locally holds the data in memory for longer. To help protect a Mac or Windows PC, local code defaults to a virtual machine that is isolated from other installed software and from any files not added. This local option works through the Claude desktop app, and Enterprise members can use it once their admin has enabled it.